An unusually fast run of Security posture attestation edits by a single user can be detected by grouping Compliance API Activity Feed activities per organization and per person, then counting distinct activities in a sliding window:

```sql
type == "org_security_control_attestation_updated"
AND actor.type == "user_actor"
| group by organization_uuid, actor.user_id over a sliding 1 hour of created_at
| where count(distinct id) >= 10
```

Ten changes in one hour is only a starting point, so set both numbers from what your organization normally does. This pattern is Anthropic's sample rule "One person made many attestation changes" for security information and event management (SIEM) systems.